To help during development and for demos, the Canopy project management app is meant to be filled with generated sample records. The assignee dropdown gets 3-5 users, and each of the 1-2 sample projects gets 10-15 issues with varied attributes. Past, current and future sprints are represented among 2-3 sprints. Activity log entries, several labels and components, and some epics (large bodies of work) with linked child issues complete the set. All of it comes from a seed data function, which the Canopy build plan in Anthropic's archived riv2025-long-horizon-coding-agent-demo repository instructs the coding agent to write.